**Q: I added our Go module's host to Allowed domains in my Claude Code cloud environment, so that should be all it takes, right? The download still dies with `The egress proxy does not look this Go module up`.**

That is half of the fix. In an Anthropic-hosted Claude Code cloud environment with **Limited** network access, you need Go to skip the Go module proxy, and that takes two entries for the module's host. For a module at `go.example.com/mylib`, put `go.example.com` in both places:

1. The environment's **Allowed domains** field
2. Go's `GOPRIVATE` variable

There is a security cost to the second entry. Go doesn't verify modules against `sum.golang.org` when their host is listed in `GOPRIVATE`, so restrict the list to hosts you trust.